**`claude_data_certified_queries_plugin_id`**

`claude_data_certified_queries_plugin_id` is an update in a `ClaudeOrganizationSettingsUpdated` activity from Anthropic's Compliance API (`GET /v1/compliance/activities`). It records that the plugin holding the organization's Claude Data certified queries, which are queries marked as trusted for Claude to reuse, was chosen, changed or cleared. Its values are optional strings containing the plugin's tagged ID. A null `current_value` means the choice was cleared. A null `previous_value` means either that no plugin had been chosen or that its ID had not been recorded.